**Why a longer or reworded answer could still pass a RAG evaluation**

An answer about sending images to Claude added implementation details that the reference answer lacked, and it was still marked correct. It had kept the essentials, base64 encoding and the four supported formats, and nothing in it conflicted with the reference. That pattern ran through the recorded end-to-end evaluation in Anthropic's Claude Cookbook guide to retrieval augmented generation (July 2, 2024): covering the key information without contradiction earned a pass, whatever the phrasing. The model applying this grading on substance was Claude 3.5 Sonnet, acting as judge.